Channel-level access in Claude Tag is access an admin adds on a Slack channel's page, or a bundle (a group of access, such as connector credentials) applied to that channel. It reaches that channel's sessions. Public channels need extra care: anyone who joins gets the benefit of the access, and it can also carry over to public code channels started from the channel. A code channel is a Slack channel dedicated to one piece of work.